**Security debt tracking and collaborative security education**

Security debt tracking and collaborative security education are two uses of Claude Code suggested in Anthropic's guide "Scaling agentic coding across your organization". In the first, Claude Code identifies and catalogs technical security debt, meaning outdated dependencies, deprecated security practices or missing security controls, and prioritizes remediation efforts. In the second, it explains security issues in developer-friendly terms, so that each security review becomes a learning opportunity rather than just a compliance checkpoint.